**Q: Where do mail credentials live on a self-hosted Claude Managed Agents server? I expected the user and password to sit side by side.**

They're split. The user name is a setting, `mail.username`, while the password comes from an environment variable, `CMA_MAIL__PASSWORD`. Having only one of them is a settings error, and each half-configured state has its own message.

With only the user name, you see `mail.username is set and the mail password is not`. Set `CMA_MAIL__PASSWORD`, or remove `mail.username`.

With only the password, you see `the CMA_MAIL__PASSWORD environment variable is set and mail.username is not`. Set `mail.username`, or remove the variable.

Both messages show in the server log and in the output of the `check-mail` command. Finish with a server restart.